Kepler, the startup founded in 2025 by Vinoo Ganesh and John McRaven, built three compliance features into its financial research platform from the start: full audit logging, siloed customer environments and end-to-end provenance. Anthropic's April 30, 2026 article "How Kepler built verifiable AI for financial services with Claude" gives the reason: financial institutions require compliance infrastructure before they engage. Provenance here means that a figure can be traced to its origin. In Kepler Finance, an analyst can follow a number back to its exact line item in the underlying document.